**Some calls for one customer return 401 while others return `user_profile_billing_not_authorized`. Two separate bugs?**

Both can come from one event: the customer's Linked billing connection (beta, Claude Platform) has ended. As long as your app still exists and no new connection has taken its place, requests billed to that customer typically start being refused within about 10 seconds, with `user_profile_billing_not_authorized`. A request that carries the ended connection's access token can get `401 authentication_error` instead.

To confirm, open your User profiles page, where the customer's profile reads **Unlinked**. You don't need a fresh profile to recover, because you can link the customer again with the same one.